A text message the day before a free trial renews lets a person decide whether to keep the service. That reminder is the purpose of free-trial tracking, a feature Rocket Money's Aaron Dignan told Anthropic the company was about to roll out. It works by reading the user's Gmail and spotting a newly started trial. The assistant behind it is Rowan, built on Claude, which users can already ask in everyday language to report spending, negotiate a bill or cancel a subscription, after which it carries out the task.